**Q: I'm juggling classes, a part-time job and trying to see my friends. Is there anything for Claude that could plan all of that?**

Goony, a plugin in the Claude Marketplace, is aimed at that problem. According to its listing, it plans a user's whole week, including classes, deadlines, gym, shifts and plans with friends, right from their chat with Claude. The Claude Marketplace listed Goony under "Trending now," the heading it uses for plugins that were growing fast that week. A plugin in the marketplace connects apps, data and tools to Claude.